Claude Sonnet 5.6 offers no thinking-off mode: it always thinks, that is, its reasoning cannot be switched off. This matters for migrations on Claude Platform. A developer whose Messages API requests currently run with thinking turned off, and who wants to adopt Claude Sonnet 5.6, should begin at `low` effort. Effort is the setting to lower for faster or cheaper responses when thinking stays on.